Before launch, the product manager of a board game design studio's assistant wants a list: which user questions will make Claude actually run a program? Designers ask about dice odds, playtest spreadsheets and ten-thousand-round trials.

With the code execution tool in a Claude API request, a supported model such as `claude-opus-5-6` makes that choice itself, running code in a sandboxed container when a request benefits from computation or file handling. Four kinds of request qualify:

- Non-trivial math, meaning large numbers, many steps or precision-sensitive results
- Data analysis, file parsing or visualization
- Algorithm execution or simulation
- Explicit requests to "run," "compute," or "execute"

Exact odds for a long chain of dice rolls fall under the first kind, a playtest spreadsheet under the second, and the ten-thousand-round trial under the third. A designer who writes "compute the expected score" matches the fourth. Simple arithmetic is answered directly, without code.